# Discover and Run compared in the openshell-policy quickstart

The `openshell-policy` design in anthropics/claude-quickstarts holds Claude Managed Agents sessions in NVIDIA OpenShell sandboxes under a ceiling, the signed limit on the network access a kind of agent may ever hold. Its two phases differ mainly in whether proposals, an agent's requests for new rules, are accepted.

| | Discover | Run |
|---|---|---|
| Question answered | "what does this agent need?" | "is it held to what we agreed?" |
| Proposals | On, in staging; `grow` decides each one | Off |
| How the profile's `policy.yaml` changes | `promote` and `shrink` turn observed use into a diff that a person reads and merges | Only by a reviewed commit that CI proves |
| What holds an agent following injected instructions | The ceiling and nothing tighter | Its starting policy, which it cannot widen |

In Run the dispatcher also proves every sandbox. Moving from Discover to Run is a human step: someone freezes the policy and narrows the ceiling to fit.

The injection row carries a warning. During Discover, an agent obeying injected text can ask for each ceiling rule and be given it. `grow` is not a control against that, and neither is the "used it" test in `promote`, since the agent decides what it uses. A person does read the diff before any of it reaches other sessions. An agent that merely makes a mistake or wanders is held by the ceiling and by its starting policy, which is close to what the task uses.

Both phases share a core: the signed ceiling, the prover client, `prepare`, `verify-sandbox`, `check`, the hook, the ledger, the collector and the kill switch. The parts that serve Discover are `grow`, `promote`, `shrink`, the breaker and the Claude reviewer.